"Can't we just send it to whichever model is handy?" asks a junior developer on a gardening-advice service, after a question about pest control is declined. Her draft copies the declined request unchanged, swaps the model name and sends it again.

The concept she is reaching for exists on Claude Platform as the fallback model: a model that takes over a refused request. Her draft skips two checks, though. First, Anthropic documents which models can take over a refused request, so the replacement should come from that list and not from convenience. Second, it documents what to change in the request when a fallback model takes over, so an exact copy with a new model name should not be assumed correct. She should pick an eligible fallback model, then apply the documented request changes before sending.